**Need a realistic fixture for unit-testing a failed OAuth credential check. Got one?**

Here is a failed `vault_credential_validation`, the object that `mcp_oauth_validate` returns for a vault credential in Claude Managed Agents (beta):

```json
{
  "type": "vault_credential_validation",
  "credential_id": "vcrd_01ABC...",
  "vault_id": "vlt_01XYZ...",
  "validated_at": "2026-04-29T17:12:00Z",
  "has_refresh_token": false,
  "status": "invalid",
  "mcp_probe": {
    "method": "initialize",
    "http_response": {
      "status_code": 401,
      "content_type": "application/json",
      "body": "{\"error\":\"invalid_token\"}",
      "body_truncated": false
    }
  },
  "refresh": {
    "status": "no_refresh_token",
    "http_response": null
  }
}
```

`mcp_probe` records the MCP handshake step that failed: `initialize` got a 401 JSON reply saying `invalid_token`, with the body untruncated. `refresh` records the refresh outcome, which is `no_refresh_token` here and agrees with `has_refresh_token: false`. Because the overall `status` is `invalid`, your test should expect a prompt asking the end user to re-authorize.